**Is there a built-in way to see the past sessions my agent has run, or do I have to track them myself?**

The TypeScript Agent SDK (`@anthropic-ai/claude-agent-sdk`) has a function for this: `listSessions()`. It discovers past sessions and returns light metadata about each one, such as its ID and display title. Its signature is:

```typescript
function listSessions(options?: ListSessionsOptions): Promise<SDKSessionInfo[]>;
```

The call resolves to an array of `SDKSessionInfo` objects, one per session. You choose the scope: pass a project directory in `options.dir` to see the sessions for that project, or leave it out to list sessions across every project. The `options` argument itself is optional, so `await listSessions()` is a valid call.